Three steps cover the life of an event listener in a React Native app that uses the Zoom Video SDK. Listeners get registered a single time close to the app or session root; the payloads that events carry are then turned into typed updates to state; and cleanup is retained so that listeners are removed on unmount or leave. This sequence is set out in the Event Handling Pattern example of the Zoom plugin, a partner-built Claude plugin in the anthropics/knowledge-work-plugins repository.